Changing what the Model Context Protocol (MCP) Code of Conduct says takes two steps in order: a Working Group reaches consensus, and the Core Maintainers then approve. The group that supplies the first step is the Governance Working Group. It writes and keeps up the Code of Conduct wording and the neighbouring reporting and escalation documentation, though it does not moderate individual cases.